**The Gadget Flow Plugin for Claude**

Gadget Flow is a shopping plugin that appears in the Claude marketplace on claude.com, where it can be added to Claude. Its listing describes the plugin as a way to find gadgets and gifts "for anyone on any budget." The same listing says that the plugin filters by category, brand or use case, compares top picks side by side, shares them, and reads the latest from the Gadget Flow blog.

The plugin has two kinds of parts. The first is a connector, named Gadgetflow, which links to the site thegadgetflow.com. The second is a set of four skills, each a named capability with a description of what it does and when it should be used. They are called compare-gadgets, filter-gadgets, find-gadgets and share-gadgets.

Of the four, find-gadgets is the one concerned with discovery and reading. It finds gadgets, products or gift ideas on Gadget Flow. It also reads existing Gadget Flow material of three kinds: a product page, a review or a blog guide. Requests that call for it include someone asking to find a gadget or a gift, and someone asking what Gadget Flow has. A person who writes "find me a gift idea" and a person who writes "what does Gadget Flow have?" are therefore both making the kind of request that find-gadgets is meant to handle.